Chloe trains new staff at a recruiting agency that gathers public web data with Claude. A trainee asks what the plugin they use has for looking things up in the vendor's manuals, and whether there is any way to flag that something went wrong.

The agency uses the Apify plugin, which is listed in the Claude marketplace as a way to "extract data from any website with thousands of tools." Three of its tools answer the trainee's question:

```
search-apify-docs
fetch-apify-docs
report-problem
```

The first two are documentation tools. Their names differ only in the opening verb, search in one and fetch in the other, and both end in `-apify-docs`. The third, `report-problem`, is named for reporting a problem. Chloe adds all three to her onboarding notes beside the plugin's tools for Actors, Apify's term for its scraping and extraction tools.